**Reading a Claude API key in local Python code without hardcoding it**

A Python script on a developer's machine can fetch its Claude API key from an environment variable instead of holding the key itself:

```python
from dotenv import load_dotenv
import os

load_dotenv()
my_api_key = os.getenv("ANTHROPIC_API_KEY")
```

For this to work, the project directory needs a `.env` file containing the line `ANTHROPIC_API_KEY=your-api-key-here`, with the real key as the value. That file must stay out of source control through the ignore file, for example `.gitignore`. In the cloud, encrypted secret storage is the better choice. The package that provides `load_dotenv` is python-dotenv, installed with `pip install python-dotenv`.